**Code review: classifying incoming MCP messages in TypeScript**

This review concerns a function that sorts decoded messages for a Model Context Protocol (MCP) implementation targeting schema version 2026-07-28. Its argument is a `JSONRPCMessage`, the schema's name for any valid JSON-RPC object read from or written to the wire: a `JSONRPCRequest`, a `JSONRPCNotification` or a `JSONRPCResponse`.

Submitted version:

```ts
function classify(msg: JSONRPCMessage) {
  if (!("id" in msg)) return "notification";
  if ("method" in msg) return "request";
  return "error" in msg ? "error" : "result";
}
```

**Finding: the first line mislabels some errors.** The author is right that a `JSONRPCNotification` has no `id`. It consists of `jsonrpc: "2.0"`, a `method` string and optional `params`, and it expects no response. A missing `id` does not prove that a message is a notification, though. `JSONRPCErrorResponse` declares `id?: RequestId`, so an error reply can be valid with only `jsonrpc: "2.0"` and `error`. The submitted code would call that message a notification and the error would go unnoticed.

Suggested version:

```ts
function classify(msg: JSONRPCMessage) {
  if ("method" in msg) return "id" in msg ? "request" : "notification";
  return "error" in msg ? "error" : "result";
}
```

Testing `method` first separates requests and notifications from replies, and `id` then decides only between the first two.

**Note for callers.** The `"result"` branch yields a `JSONRPCResultResponse`, the successful reply, in which `jsonrpc: "2.0"`, `id` and `result` are all required, so `id` can be read directly. Code on the `"error"` branch has to handle an absent `id`.